A move away from writing code and toward orchestrating the agents that write it, with human judgment, oversight and collaboration kept in place to ensure quality outcomes, is the common thread running through eight trends expected to define agentic coding in 2026. That reading of where software development is heading comes from Anthropic, which sets out the eight trends and names this central theme in its 2026 Agentic Coding Trends Report.